A `skillOverrides` entry named `auto-mode-setup` turns off two things in Claude Code: the `/auto-mode-setup` command, which drafts auto mode environment entries, and the dialog that offers to run it. Add the entry to `~/.claude/settings.json`:

```json
{
  "skillOverrides": {
    "auto-mode-setup": "off"
  }
}
```

`/auto-mode-setup` is a built-in command, not a bundled skill. The `skillOverrides` entry applies to it anyway, but `disableBundledSkills` doesn't turn it off.